**Side by side: two ways to split an eval for hillclimbing**

Hillclimbing a prompt or agent configuration on the Claude API often uses a split. An analyzer studies the *train* cases and proposes fixes, and the *test* (held-out) cases show whether those fixes generalise. The split only works if both slices represent one population.

| | Random draw, stratified by `tags[0]` | Lowest baseline scores go to train |
|---|---|---|
| Allowed? | Yes, this is the required method | No, baseline score never decides the split |
| What the analyzer reads | A slice of the same population as test | Only pathological cases |
| What its fixes target | The population | The tail |
| Re-running train | Cases were not selected on score | Cases "improve" by chance (regression to the mean) |
| Risk in the results | Checked at baseline, as below | Healthy train gain, flat held-out score |

Stratifying by `tags[0]`, each case's first tag, means that the random draw is made within each tag's group of cases.

The usual argument for the right-hand column is that failures are where the lessons lie. The random split does not give that up: the analyzer remains free to concentrate on whichever train cases failed. What it avoids is defining the train slice by failure.

The baseline run provides the test of a split. Compute the mean score for train and for test, and confirm that they agree within noise. If they disagree by more than that, draw the split again before round 1 begins.